Mei is building a dashboard of how actively her organization edits its shared Claude Code memory. Her script measures the length of the key lists in each activity record, and the chart never moves off zero, even on busy days.

Her script reads fields that carry no data. In the `claude_code_team_memory_updated` activity of the Claude Compliance API feed (`GET /v1/compliance/activities`), `keys_deleted`, `keys_written` and `repo` are withdrawn and never populated. Two count fields replace the key arrays:

- `keys_written_count`: the number of team memory entries created or updated
- `keys_deleted_count`: the number of team memory entries removed

Both counts are optional and can be null, so Mei's code should allow for a missing value. She also drops her planned per-repository breakdown, because `repo` holds nothing on this activity.